To see the installation settings of a given organization plugin, send GET /v1/organizations/plugins/{plugin_id}/installation_settings. With the Anthropic Go SDK that request is `client.Organization.Plugins.InstallationSettings.List`. Its string argument is the plugin ID, whereas the sibling methods `Update` and `Remove` put a target in that position. Results arrive as `anthropic.PluginInstallationSetting` items wrapped in a `*pagination.PageCursor`.

```go
var query anthropic.OrganizationPluginInstallationSettingListParams
settings, err := client.Organization.Plugins.InstallationSettings.List(ctx, pluginID, query)
```